**Errata for an internal wiki page on MCP tunnels in Claude Enterprise**

An MCP tunnel lets claude.ai use a private Model Context Protocol (MCP) server as a custom connector. Our wiki draft about it had four errors.

**Draft:** "If **Tunnels** is listed in **Organization settings**, we already have access."
**Correction:** That inference fails for organizations in the claude.ai research preview. They already see the page and still have to ask their Anthropic account team for access before upgrading. A tunnel is from the research preview if its page shows a **Beta** badge or **Beta token**, or has no **Connect tokens** section.

**Draft:** "Once the connector works, our Managed Agents can use the same tunnel."
**Correction:** The Claude Enterprise tunnel is for claude.ai. Claude Managed Agents and the Messages API need their own MCP tunnel, set up separately on Claude Platform, even when the private server is the same one.

**Draft:** "Anthropic issues the proxy's certificate."
**Correction:** In a typical install of the tunnel stack, the `setup` component running in our network creates the server certificate for `mcp-proxy` and the certificate authority (CA) that signs it. It adds the CA to the tunnel so that Anthropic can verify the certificate, and its scheduled runs renew the certificate. `setup` uses the tunnel certificate API, which is in beta, unless we use our own certificates.

**Draft:** "A tool call that starts will always finish."
**Correction:** Calls through the tunnel can be interrupted. Tools that run for a long time, such as our nightly report export, should be built so that repeating them is safe.